**Checking afterward which files the agent opened**

An engineering manager, Kofi, receives a review from his team's agent and doubts that it consulted the checklist stored in the repository.

The event history of a Claude Managed Agents session (beta `managed-agents-2026-04-01`) settles the question. In the Anthropic Python SDK, `client.beta.sessions.events.list` returns the session's events. Each tool call is an `agent.tool_use` event, and calls to the built-in file-reading tool have the name `read`, with the path in `input` under `file_path`.

```python
BETAS = ["managed-agents-2026-04-01"]

reads = [
    ev.input.get("file_path")
    for ev in client.beta.sessions.events.list(session.id, limit=1000, betas=BETAS)
    if ev.type == "agent.tool_use" and ev.name == "read"
]
for path in reads:
    print(path)
```

With `client` as an `anthropic.Anthropic()` instance and `session` as the session under review, Kofi looks through the printed paths for the checklist skill's `SKILL.md`, the instruction file kept under `.claude/skills/<name>/` in the mounted repository.